**Checking an organization's Messages API rate limits**

To see which rate limits apply to an organization's use of the Messages API, the Claude API beta offers a `GET` call at the organization level. No workspace ID or other identifier goes into the path, which is simply `rate_limits` under `/v1/organizations`:

```
GET /v1/organizations/rate_limits
```

The beta reference lists this operation under the name List Organization Rate Limits.